`forceLoginOrgUUID` is a managed-profile key that limits standard Claude Desktop sign-in to the organization IDs it holds. On a device that has it, the key's value applies in place of two Enterprise Admin Console controls: the **Block other accounts after a member signs in** switch and the **Allowed organizations** list. Those controls also don't apply where a device's managed profile restricts the deployment mode, so that profile should set `forceLoginOrgUUID`. Claude Desktop versions before 2.37337.0 ignore the admin console when the key is set.